`restart: unless-stopped` is set on every service in the Compose file of the MCP tunnels quickstart for Claude Platform, a feature in research preview that links Claude to a private MCP server. That file, `docker-compose.yaml`, has three services. `mcp-proxy` and `cloudflared` form the tunnel stack, and both of their images are pinned by sha256 digest. `hello-mcp` is the sample MCP server. This excerpt keeps only the image and restart lines:

```yaml
services:
  mcp-proxy:
    image: us-docker.pkg.dev/anthropic-public-registry/images/mcp-proxy@sha256:d243d30642d39857a0579e465cb3b9bf3ae7c1141e83143bb6856777a31467a5
    restart: unless-stopped
  cloudflared:
    image: cloudflare/cloudflared@sha256:0e56c13c7058fcef9c4f0e7d83372f82330548dbf8f8b366f3d8b506526d93b2
    restart: unless-stopped
  hello-mcp:
    image: python:3.13-slim
    restart: unless-stopped
```